**What should I cut first from a schema that won't compile?**

*The JSON file for my Claude structured outputs schemas isn't even long. Sometimes I get the "too complex" 400, and one variant ran until it timed out. Two separate bugs?*

Both have the same fix. File length can mislead, because optional parameters, union types, nested objects, and the number of tools interact and can make the compiled result disproportionately large. Those four features are where to look.

Going over the internal size limits returns a 400 error with `Schema is too complex for compilation.` A schema that passes the explicit check (256 tools with `strict: true` per request) but compiles to something very large might instead reach the 180-second compilation timeout. Reducing the schema's complexity addresses either outcome.